**What format should my eval data be in?**

I thought I'd need a special file type to store test cases for Claude. Do I?

No special format is needed. The Claude Cookbook recipe "Building evals" (March 3, 2024) defines its dataset as a plain Python list of dictionaries. Each dictionary pairs an input with its golden answer, the reference that the model's output is compared against. Two of its three entries:

```python
eval = [
    {"animal_statement": "The animal is a human.", "golden_answer": "2"},
    {"animal_statement": "The animal is a snake.", "golden_answer": "0"},
]
```

The golden answers here are strings, such as `"0"`. The recipe notes that in practice you might keep the eval in a jsonl or csv file instead of in the code.